**Smallest working Python call to Claude Opus 5.6 on Claude Models on Google Cloud (Anthropic managed)?**

Install `anthropic[google_cloud]` and use the `AnthropicGoogleCloud` client, which is in beta:

```python
from anthropic import AnthropicGoogleCloud

client = AnthropicGoogleCloud()

message = client.messages.create(
    model="claude-opus-5-6",
    max_tokens=1024,
    messages=[{"role": "user", "content": "Hello, Claude"}],
)
print(message)
```

Before it runs, you need a project with an active subscription and a fully set up Anthropic organization, the `roles/claude.user` role for the calling identity, and Application Default Credentials for that identity. Export `ANTHROPIC_GOOGLE_CLOUD_PROJECT` and `ANTHROPIC_GOOGLE_CLOUD_WORKSPACE_ID` so the constructor needs no arguments. If you have a zero data retention (ZDR) arrangement, check that it applies to Claude Opus 5.6 before you call that model.